**Q: What are "mods" in Claude Code, and when did they show up?**

Anthropic introduced mods for Claude Code on October 1, 2026. A mod is a small TypeScript function that changes how Claude Code works, covering both its behavior and its appearance. Anthropic's announcement names four broad things a mod can do: rewrite a prompt, add new UI, replace a built-in feature, or add functionality that is entirely new. The announcement was titled "Customize Claude Code with mods" and described the idea as changing how Claude Code behaves and looks with a few lines of TypeScript.